**The effort parameter as a computer use setting**

The effort parameter trades intelligence against token spend, with the levels `low`, `medium`, `high`, `xhigh` and `max`; Claude Sonnet 5 defaults to `high`. It is also worth experimenting with in computer use, where the model operates a user interface, because changing effort can help tune how the model behaves. Effort sits alongside image resolution as a variable, and the ideal settings for a particular use case come from tests that you run yourself.